`$(go env GOPATH)/bin` is the directory that receives the `ant` binary when you install the Claude API's CLI from source with Go 1.26.11 or later:

```bash
go install github.com/anthropics/anthropic-cli/v2/cmd/ant@latest
```

That directory needs to be on your `PATH`. When it isn't there already, append it:

```bash
export PATH="$PATH:$(go env GOPATH)/bin"
```